Who needs what permission? The question comes up on a call between the builders of a pharmacy-shelf label writer and a partner store that will trial paying for its own Claude usage. On the store's side, the person joining handles payments but isn't an administrator.

She qualifies. With Linked billing, a beta feature on the Claude API that lets customers link their organizations to an app and be charged for its requests, a test user links an organization where they hold the Admin or Billing role. Her Billing role is enough, once her Claude account email is on the app's **Test users** list. The builders face a narrower rule: testing and publishing the app takes the Admin role in their own organization, plus an app already set up for Linked billing. Whoever on their team manages testers and publishes must therefore be an Admin.